Every few months Kenji, a workspace administrator, checks whether his company has received a newer Claude model and then updates the Slack setup by hand. He keeps a calendar reminder for the chore.

The Claude Tag **Model** picker can retire that reminder. Along with individual models, it lists model families. When a scope (a channel, a workspace, or the whole organization) is set to a family option, sessions start on the newest model of that family that the organization allows. Once the organization gets a newer one, the scope moves to it without anyone changing the setting.

Kenji also wondered whether the choices shrink because some colleagues have limited model access. They don't. The picker's options are the models the organization allows, such as Opus and Sonnet models, regardless of any individual member's own model access.